Seeing `msauth.com.anthropic.claudefordesktop://auth` move to an **iOS/macOS** section after saving is expected when registering the Entra app for the Microsoft 365 connector in Claude for Government, because that section and **Mobile and desktop applications** are both public-client platforms. What matters is that the app's three redirect URIs are listed in `publicClient.redirectUris` rather than `web.redirectUris`. Claude Desktop has no use for `msauth.com.anthropic.claudefordesktop.helper://auth`, so remove it if present. Both checks are made under **Manage > Manifest**.